**In Anthropic's AskUserQuestion HTML previews demo, what actually happens first when I hit Run?**

The browser sends your prompt to the server over WebSocket. The Node.js server then calls `query()` from the Claude Agent SDK for TypeScript and starts streaming. Those two steps open the round trip between browser and server.

Everything else follows from that stream. Once Claude decides to ask a clarifying question with the `AskUserQuestion` tool, the server passes the question back to the browser and waits for your choice. The browser never calls the SDK itself, because the SDK runs the Claude CLI as a subprocess on the server.